**`CLAUDE_CODE_SUBAGENT_MODEL_FORCE` in Claude Code**

`CLAUDE_CODE_SUBAGENT_MODEL_FORCE` is an environment variable that Claude Code 2.1.257 added on September 1, 2026. It applied `CLAUDE_CODE_SUBAGENT_MODEL`, or the main model, to every subagent, ignoring both per-spawn model overrides and overrides in an agent definition. Those overrides otherwise win: version 2.1.251 (August 28, 2026) had changed `CLAUDE_CODE_SUBAGENT_MODEL` to set only the default subagent model, below an agent definition's `model:` and an explicit per-spawn model.